A scheduled run of a Claude Managed Agents deployment can start slightly later than the time shown for it. The cause is jitter, a small offset that is specific to the schedule and applied to every fire, so the real start falls at the listed time or soon after. The Anthropic Terraform provider's documentation notes this for the timestamps in `schedule.cron.upcoming_runs_at`, part of the `anthropic_beta_deployment` data source.